A platform developer at a publishing house wants one editor's cloud Cowork sessions sorted by activity, so he planned to combine an activity sort with a user filter.

The Compliance API does not allow that pairing. `GET /v1/compliance/apps/sessions/remote`, the list of remote sessions (Cowork sessions in Anthropic-managed cloud environments), has an `order_by` parameter with two values. `created_at` is the default and puts the newest sessions first. `updated_at` puts the least recently active first and comes with conditions: `updated_at.gte` or `updated_at.gt` must be sent on every page, its value must fall within the last 30 days on the first page, and `organization_ids[]` is the only other filter allowed.

```http
GET /v1/compliance/apps/sessions/remote?order_by=updated_at&updated_at.gte=<time within the last 30 days>&organization_ids[]=<ORG>
```

He can drop `user_ids[]` and select the editor's rows in his own code, or keep the user filter with the default order.